A paid-social specialist at an agency, Tomás, has a fitness client launching a new class. He needs a fresh TikTok campaign, two ad groups, one video ad and one image ad, and he has to raise the budget on an older campaign. He would like help from Claude, but he wants nothing altered until he has agreed to it.

TikTok Ads by Markifact, a plugin in the Claude marketplace, is described as doing this work. According to Markifact's listing, the plugin's TikTok Ads MCP builds campaigns, ad groups, and both video and image ads. It also manages budgets, statuses and targeting. On control, Markifact states: "Every change waits for your approval."

By Markifact's account, then, the new campaign, its ad groups, its ads and the budget increase would each be held until Tomás approves them, and so would any later edit to status or targeting.